A retail team exposes its inventory MCP server to Claude and runs the tunnel bootstrap step on each deployment. The developer worries that repeated runs will leave a pile of duplicate tunnels, and is considering a wrapper script that checks first.

The `setup init` command for MCP tunnels on Claude Platform (research preview) already handles this. Its `--tunnel-id` flag, also read from the `TUNNEL_ID` environment variable, takes the ID of the tunnel to attach to, in the form `tnl_...`. The flag has no default. When it is omitted, a new tunnel is created, but a tunnel ID already stored in the output destination is reused on re-runs. Keeping the same `--output` between deployments therefore keeps the same tunnel. To name one explicitly:

```bash
docker compose run --rm setup init --api-url "$API_URL" \
  --tunnel-id "$TUNNEL_ID" --output dir:/path
```